The thinking block drop was one of four breaking changes from Claude Fable 5.1 that Anthropic listed on November 9, 2026 for Claude Fable 5.2 and Claude Mythos 5.2. No other model read the thinking blocks of these two models. For that reason, the API removed those blocks when a conversation switched to another model. The request did not fail, which set this change apart from the other three, each of which returned a 400 error.